The owner of a food truck buys from the same produce supplier every week, and those charges always belong in the same category. He is tired of making the same choice over and over, but he does not want software inventing habits for his books without asking.

Rules in the QuickBooks in Claude plugin address both concerns. The plugin, which Anthropic built in partnership with Intuit and launched on December 8, 2026, can be taught how a business works. If a vendor always goes in the same category, the user tells Claude to remember that as a rule. The user approves each rule before it is used. The food truck owner would tell Claude to remember the supplier's category as a rule, look at that rule, and approve it before it takes effect.